**Q: A coworker told me the OpenRush plugin for Claude only covers keywords and has nothing for backlinks or AI visibility. True?**

Your coworker is mistaken, judging by the tool list on OpenRush's Claude marketplace page. Two tools are named for backlinks, meaning links from other sites: `inspect_backlinks` and `compare_backlink_gap`. For competitor work the list also has `discover_competitors` and `compare_keyword_coverage`. Two further tools have AI in their names, `discover_ai_citations` and `inspect_ai_visibility`. All six are among the 24 tools listed for OpenRush, a plugin for search engine optimization and competitor analysis with live search data. The page gives the tool names without saying what each one returns.